Picture a cloud team writing a tight AWS organization policy exception for its Enterprise Frontier Safeguards (beta) bucket on Amazon S3. It allows `sts:AssumeRole` and `sts:SetSourceIdentity` from Anthropic's roles prefixed `anthropic-storage-broker-` or `anthropic-review-broker-`, which should suffice. If the Claude Console's **Test setup** check then passes, coverage of `anthropic-review-broker-` remains unshown, since the `review` role is never tried. The team should also know that the passes Anthropic has seen all came with the account-wide exception.